A user who asks "is this accessible?", or who types "check a11y" or "audit accessibility", is using phrases that trigger a specific skill. So is someone who reviews a design's touch target size, screen reader behavior, color contrast or keyboard navigation ahead of handoff. In each case the matching skill is accessibility-review, the WCAG 2.1 AA audit skill of the Design plugin in Anthropic's knowledge-work-plugins repository.